**Q: I see "inference geo" and "workspace geo" mentioned for Claude. Which one does what?**

Both terms belong to data residency on Claude Platform, and each names a control over a different location. Inference geo covers where model inference runs, meaning where the model does the processing of your request. Workspace geo covers where data is stored at rest.

An easy way to keep them apart is to ask whether your question concerns computation or storage. "Where does the model run?" is an inference geo question. "Where is my data kept?" is a workspace geo question. Data residency provides controls for the two of them.